**Q: How do I let users see their own camera in a Win32 window with the Zoom Video SDK?**

Use the Canvas API, in which the SDK does the rendering. The Zoom plugin's UI Integration Guide for Zoom Video SDK Windows (anthropics/knowledge-work-plugins) shows the steps: call `getVideoHelper()` on the `IZoomVideoSDK` object to get an `IZoomVideoSDKVideoHelper*`, then pass your window handle to `startVideoCanvasPreview(hwnd)`. The SDK renders directly to that handle. To check for success, compare the result to `ZoomVideoSDKErrors_Success`.

```cpp
bool ZoomSDKManager::StartVideoPreview(HWND hwnd) {
    IZoomVideoSDKVideoHelper* videoHelper = m_pZoomSDK->getVideoHelper();
    
    // SDK renders directly to the window handle
    ZoomVideoSDKErrors ret = videoHelper->startVideoCanvasPreview(hwnd);
    return ret == ZoomVideoSDKErrors_Success;
}
```

In this method, `ZoomSDKManager` is the app's own manager class and `m_pZoomSDK` is its `IZoomVideoSDK*` member.